Code in a Vaadin application can contain a workaround for something that Vaadin already handles through an existing API. Finding such spots is the job of a review skill whose purpose the marketplace listing gives as "reviewing code for workarounds where Vaadin already has an API." The skill ships as part of the Vaadin plugin in the Claude marketplace.